Passing `multiagent` to the Python SDK's `client.beta.agents.create()` produces a coordinator, an agent that delegates within a Claude Managed Agents session (beta). Here `reviewer` and `test_writer` are existing agents. The roster mixes a bare ID, a pinned version and `self`, and the `system` prompt says whom to delegate to and when to start a workflow run. Amazon Bedrock does not take this type.

```python
orchestrator = client.beta.agents.create(
    name="Engineering lead",
    model="claude-opus-5-6",
    system="You coordinate engineering work. Delegate code review to the reviewer and test writing to the test agent. For a change across many files, start a workflow run that reviews them in parallel.",
    tools=[{"type": "agent_toolset_20260401",
            "default_config": {"permission_policy": {"type": "auto"}},
            "configs": [{"name": n, "enabled": False} for n in ("web_fetch", "web_search")]}],
    multiagent={
        "type": "multiagent_20261001",
        "subagents": {
            "type": "enabled",
            "predefined_agents": [
                reviewer.id,
                {"type": "agent", "id": test_writer.id, "version": 4},
                {"type": "self"},
            ],
            "inline_agents": {"type": "disabled"},
        },
        "workflows": {"type": "enabled", "predefined_agents": [reviewer.id],
                      "inline_agents": {"type": "disabled"}},
    },
)
```